Setup hooks in Claude Code can be triggered ahead of a print-mode session from the command line, and the hook's matcher determines which flag to pick. For Setup hooks with the `maintenance` matcher, the flag is `--maintenance`. Those with the `init` matcher are run by `--init`. Neither flag is available outside print mode, which is the `-p` form that answers a query and then exits.

```bash
claude -p --maintenance "query"
claude -p --init "query"
```